Getting Claude to produce designs that match a brand starts with a setting and ends with a check. If Design systems is off in Organization settings > Artifacts, an Owner has to turn it on. Designers then collect references that show the brand, for example codebases or slide decks, and build the system either in a chat or in Claude Code. Finally, they confirm that Claude's output is consistent with the brand. This sequence creates the design system that Claude Design uses.